Unit tests for a log mapper at an e-bike repair network need a realistic fixture, and the developer would rather not guess the shape of a security sign-off record.

In the Compliance API Activity Feed on Claude Platform, each element of the response's `data` array is an activity. A Security posture activity looks like this:

```json
{
  "id": "activity_01Hq7ZtYc4Vb2NmKx8RsPd3W",
  "type": "org_security_control_attestation_updated",
  "created_at": "2026-10-20T15:04:00.220114Z",
  "organization_id": "org_01JuY4bkwkH1x4PodBJaWmh2",
  "organization_uuid": "91012d09-e48b-438e-a489-1bebfd8fa6f9",
  "actor": {
    "type": "user_actor",
    "email_address": "priya@example.com",
    "user_id": "user_01WxYzAbCdEfGhJkMnPqRsTu",
    "ip_address": "192.0.2.34",
    "user_agent": "Mozilla/5.0..."
  },
  "control": "directory_sync_enabled",
  "action": "attested",
  "status": "accepted_risk"
}
```

In this example, `actor` identifies the person who attested, meaning the person who recorded a statement about the security control (a recommended setting or practice) named in `control`. The `action` says what happened to that attestation, and `status` holds its value. More fields and values exist than this one example shows.